When a customer never replies to a plant's questions, the Claude for Manufacturing quoting chain marks the inquiry stale rather than cancelling or declining it. The time is counted from the recording of `questions_sent_at`, which happens once the estimator says the questions went out. If answers do arrive, they go back to step 2, where they are extracted into the intake form, instead of straight to step 5; the register of gaps gets shorter and step 5 scores the bid/no-bid again. These rules come from the `rfq-to-quote` skill.